**Q: I juggle lots of Claude Code sessions and would love to have a script name each one automatically. Is there a hook for that, and does it work when I pick an old session back up?**

Use a `SessionStart` hook. Claude Code 2.1.152 (May 27, 2026) let hooks for that event set the session title. The hook supplies the title through `hookSpecificOutput.sessionTitle`, meaning a `sessionTitle` field inside the `hookSpecificOutput` part of its output.

It works for both of your cases. The release applied the title on startup, when a session first begins, and on resume, when you return to an existing session. Your hook script decides what text goes in the field.